**How to fit a Claude API call inside a deadline in PHP**

Suppose a PHP job may spend about 30 seconds on one non-streaming call to the Claude API. These steps use the PHP SDK with Guzzle.

1. **Count the attempts.** The SDK retries an attempt that times out, and `'maxRetries'` defaults to 2, which makes three attempts. The worst case is timeout × (`maxRetries` + 1), plus backoff, the pause between attempts. A 30-second timeout with default retries can take 90 seconds and more.

2. **Pick numbers that leave room.** With `'maxRetries' => 1` and a 12-second timeout, the attempts total 24 seconds, leaving the rest for backoff.

3. **Put them where they work.** `new Client()` has no `timeout:` or `maxRetries:` argument. Both are `requestOptions:` keys, on the client or on one request. The SDK doesn't enforce its `'timeout'` key, so the limit goes on a Guzzle client passed as `'transporter'`.

```php
use Anthropic\Core\Exceptions\APIConnectionException;
use GuzzleHttp\Client as GuzzleClient;

try {
    $message = $client->messages->create(
        model: 'claude-opus-5-6',
        maxTokens: 1024,
        messages: [['role' => 'user', 'content' => 'Hello']],
        requestOptions: [
            'transporter' => new GuzzleClient(['timeout' => 12.0]),  // seconds
            'maxRetries' => 1,
        ],
    );
} catch (APIConnectionException $e) {
    // the timed-out attempts are used up
}
```

4. **Handle the failure.** Once the retries are spent on timeouts, the call throws `Anthropic\Core\Exceptions\APIConnectionException`, and the job can reschedule itself.

5. **Log headers for error responses.** When a call ends in an error and the headers are worth recording, read them from the exception's `$e->response`.

This setup is for `create()`. A per-request timeout on `createStream()` uses `'streamingTransporter'`, because `'transporter'` is ignored there.